**Remove or delete? Choosing how to get rid of a Claude-made iOS widget**

Claude for iOS can build custom Home Screen widgets from a chat request, a beta feature on the Pro, Max, and Ultra plans. There are two ways to take one away, and they have different effects.

**Remove it when you only want it off the screen.** Touch and hold the widget, tap "Remove Widget," and confirm with "Remove." The widget still exists afterward. If Claude set up a scheduled task to supply its content, such as a morning digest, that task carries on.

**Delete it when you are finished with it.**

1. Open the widget in Artifacts.
2. Tap the three-dot menu, "···."
3. Tap "Delete."

Read the alert that appears. When it names a scheduled task, the task and its past runs are deleted along with the widget, and chats from those runs can be deleted as well.

**If the goal is to stop the task.** Three actions stop it: asking Claude, deleting the task under Scheduled, or deleting the widget. The third has an exception, since a task in a project or one you made yourself survives the widget's deletion. Signing out of Claude and deleting the app don't stop a task any more than removing the widget does.

**What neither choice erases.** Requests the widget has already sent to Claude, safety checks on its actions included, are kept according to Anthropic's data retention practices. They remain subject to those practices even after the widget is deleted.